**Finding a profile's external reference and onboarding time**

On beta user profiles, the external reference ID lives at `external_user_details.reference_id`, and the onboarding time lives at `external_user_details.onboarded_at`. These took over from `external_id` and `external_user_onboarded_at`, which the Anthropic Python SDK dropped in version 2.18.0 on 2026-12-07. In that release `programs` likewise replaced `trust_grants`, whose type was deleted too, so Python code that still references the old names needs updating.